**Domain allowlists for `browser_toolset_20260801`**

A domain allowlist is the set of hosts that Claude's browser is permitted to reach when you use the browser use tool (`browser_toolset_20260801`). Enforce it in two places. The network layer applies the restriction first, and your handler for `navigate`, the member tool that loads URLs, checks the host again after redirects. Alongside the allowlist, block loopback, link-local and private address ranges, making an exception only when the task needs them.